A restricted compliance configuration, of which zero data retention is an example, blocks both directions of a Bundle replacement in the Claude Tag API. A request that adds a repository, plugin, credential, or domain entry returns `403` with `compliance_configuration_restricted`. Replacing repositories or plugins with a shorter list doesn't avoid it, because the organization gets that `403` for every `POST`. The Claude Tag API is a beta available to Claude Enterprise organizations only.